**A way back if the change goes wrong**

Denise administers Claude for an insurance brokerage and is about to move several hundred people from one-size-fits-all access to team-by-team access. Her worry is practical: if she makes a mistake partway through, she won't remember how the membership looked beforehand. She had considered taking screenshots of the member pages.

Claude Enterprise offers a simpler backup. Before changing anything for a migration to role-based permissions, an admin should go to Organization settings > Members and export a CSV of the current members. That file serves as the reference for restoring access if the migration runs into trouble.

Timing matters here. Denise should run the export first, ahead of any changes, so that the CSV records the organization's members as they stood before the migration began.